An administrator at a small publishing house keeps a spreadsheet that maps vague Claude API key labels to their real purposes, with a column marking which keys should be switched off. He would rather have the keys themselves carry that information.

The Claude API's Update API Key endpoint, `POST /v1/organizations/api_keys/{api_key_id}`, covers both needs. Its request body accepts two parameters, `name` and `status`. The first renames the key, and the second changes its status. Both are optional, so he can send only the new label, only the new status, or the two together in one call:

```bash
curl https://api.anthropic.com/v1/organizations/api_keys/$API_KEY_ID \
    -H 'Content-Type: application/json' \
    -H 'anthropic-version: 2026-10-21' \
    -H "Authorization: Bearer $ANTHROPIC_API_KEY" \
    -d '{"name": "Old Catalog Importer", "status": "inactive"}'
```

The variable `$API_KEY_ID` holds the ID of the key being changed.